Slicing a large model file takes a while at an online 3D print shop. The developer of its quoting assistant wants the slicing function to report "not finished yet" so that Claude can check back later. The assistant uses the Claude SDK's beta tool runner, which executes tools and returns their results automatically.

The runner offers no way to do this. A tool function can't return a result that marks the tool as still running. That behavior belongs to async tools, the Messages API feature that lets Claude keep working during a slow tool, which the runner doesn't support. The feature's wait tool is unknown to the runner too. Should Claude call it, the runner replies with its unknown-tool error, such as:

```
Error: Tool 'wait' not found
```

A print shop that needs async tools must write its own loop in place of the runner.